**If I set `disableAllHooks: true` in the Agent SDK's `managedSettings` option, every hook is off, including the ones IT installed, right?**

No. That key stops user, project, and local hooks, along with hooks declared in agent frontmatter or in the SDK's `settings` option. Two kinds keep running: your application's own SDK hook callbacks, and hooks an administrator defines in managed settings. An application has no way to switch the administrator's hooks off.

The key needs Claude Code v2.1.309 or later, or TypeScript Agent SDK v0.3.309 or later. Values in `managedSettings` are parent settings, supplied by the host process, so on a machine with administrator-deployed managed settings Claude Code can ignore them unless the administrator lets an embedding host add policy.